**Expo plugin for Claude: web deploys supported, or mobile only?**

Web deploys are supported through the `eas-hosting` skill. The Expo plugin's listing in the Claude plugin marketplace says this skill deploys Expo websites and Expo Router API routes to EAS Hosting, and it labels the skill as an EAS service (paid). The tasks it names include exporting the web bundle, managing environment secrets, and running this command for both production URLs and PR (pull request) preview URLs:

```
eas deploy
```

A site and its Expo Router API routes therefore fall under the same skill, while app store submission belongs to a different one, `eas-app-stores`.